Writing forces clarity, so a research plan should be documented rather than kept in the head; rigor guards against wishful thinking, so honesty outranks optimism. The same style of preference favors a systematic process over an ad hoc one, iteration over a linear path, integration over fragments, living documents over static ones, thoughtfulness over speed, preparation over surprise, flexibility over rigidity and passion over obligation. These ten preferences are the key principles of Skill 9, the Meta-Framework of the scientific-problem-selection skill in Anthropic's bio-research plugin (knowledge-work-plugins repository).